**Authorization endpoint** holds the sign-in URL in **Tunnel OAuth configuration**, the setting that supplies OAuth URLs to a Claude Enterprise connector for an MCP server behind an MCP tunnel. The URL starts with `https://` and uses the host and port that members' browsers use, as in `https://sso.example.corp/authorize`. It may be public or on your corporate network. It can't be under `tunnel.anthropic.com`, since a tunnel hostname accepts connections only from Claude and a browser can't load it.